**Worked example: creating a Claude API workspace and adjusting its rate limits**

Suppose an engineer writes a script that creates a workspace through the Claude API and then tunes its rate limits. The script starts with Create Workspace:

```
POST /v1/organizations/workspaces
```

On the first run the response is HTTP 400 with the error code `workspace_policy_violation`. This means the request breaks the organization's Workspace Policy, and the error message states which rule was broken. The engineer reads `field` in the `WorkspacePolicyViolationErrorDetails` object and finds `"external_key_id"`, the request field to which the broken rule applies. That is the value documented for the type `WorkspacePolicyField`, but other values may be returned, so the script does not assume it is the only one. An organization admin can view the policy, and change it, in the Console.

On a later run the response is HTTP 503 with `workspace_created_incomplete`. Here the Workspace was created, although part of what the request asked for did not take effect, or may not have. The script does not send the create again. It takes `workspace_id` from `WorkspaceCreatedIncompleteErrorDetails`, and the engineer follows the error's `message`, which says what to do with that Workspace.

Once that is handled, the script reads the workspace's rate limits with List Workspace Rate Limits:

```
GET /v1/organizations/workspaces/{workspace_id}/rate_limits
```

To change them, it calls Set Workspace Rate Limits, which sets or clears rate-limit overrides for one rate-limit group in the workspace:

```
POST /v1/organizations/workspaces/{workspace_id}/rate_limits/{rate_limit_id}
```